A product manager named Luis hears the developers say that Anthropic keeps none of their Claude Code prompts. He spends his own day chatting with Claude on his phone and running Cowork sessions, and he starts drafting a team note saying that all of this is handled the same way.

The note would be inaccurate. The developers are describing Zero Data Retention (ZDR) on Claude for Enterprise, which covers Claude Code inference: prompts and responses are not stored after the response returns, except where needed to comply with law or combat misuse. Chat conversations are outside ZDR, whether on claude.ai, in Claude Desktop or in the Claude mobile apps. Cowork sessions are outside it too.

Both follow standard data retention policies even when the organization has ZDR enabled. Luis should list Claude Code under ZDR, and chat and Cowork under the standard policies.